# Worked example: a growing team with custom Claude API rate limits

A software company uses the Claude API through an organization that has custom rate limits. Its engineering group has doubled, and the platform lead handles three requests in one week.

**Monday.** A new engineer asks a colleague to email over a Claude API key. The lead declines, because a key is confidential in the same way that a personal password is. The engineer obtains a key of their own. The lead adds a reminder that keys do not belong in emails, public discussions or support tickets, even a ticket sent to Anthropic.

**Wednesday.** The finance manager asks what would contain the bill if a script ran out of control. For an organization with custom rate limits, the Claude Console has two settings for this. The lead sets spend limits on the Billing page at platform.claude.com/settings/billing, then sets workspace rate limits on the Rate limits page at platform.claude.com/usage/limits. Both act as a safeguard against unexpected usage, whether an errant script or a leaked key causes it.

**Friday.** An engineer points out that the team's API keys and other secrets have become too many to manage securely by hand. The lead proposes a Key Management System (KMS), a centralized place to store, access and manage secret keys. All secrets would sit in one encrypted location. Fine-grained access control would decide who may view or use each key, and an audit trail would track every access and change. Regular rotation would become easy. Since many KMS solutions integrate with popular cloud platforms and development tools, the lead checks the candidates against the tools that the company already uses.